`BetaDeletedClaudeCodeRBACGroupManagedSettings` is the object that Delete RBAC Group Claude Code Managed Settings returns with HTTP 200. The endpoint is in the beta Claude Code Managed Settings API, which only Claude Enterprise organizations can use. The object has two fields: `rbac_group_id`, a string, and `type`, whose value is always `claude_code_rbac_group_managed_settings_deleted`.

```json
{
  "rbac_group_id": "rbac_group_012rppKaSVsmTo6NqRDXQXNF",
  "type": "claude_code_rbac_group_managed_settings_deleted"
}
```